**The five steps of plan-validate-execute**

"Plan-validate-execute" names a way of structuring an Agent Skill, a bundle of instructions and scripts that Claude uses for a task, so that errors surface early. Its full workflow has five steps:

1. Analyze
2. Create plan file
3. Validate plan
4. Execute
5. Verify

Claude writes the plan in a structured format, and a script checks that plan before anything is executed. The pattern exists because Claude can make mistakes when it performs complex, open-ended tasks.